**Granting an MCP server fewer OAuth scopes than it advertises**

An authorization server may advertise more scopes than you want to grant to an MCP (Model Context Protocol) server. Claude Code lets you fix the requested list yourself, written as a single string with spaces between the scopes, as RFC 6749 §3.3 formats the `scope` parameter. Your list outranks scopes discovered at `/.well-known`, and it also outranks the metadata URL set in `authServerMetadataUrl`. The supported setting for this restriction is `oauth.scopes` in the server's config:

```json
"oauth": {
  "scopes": "channels:read chat:write search:read"
}
```